Remote workstations are, in the view of Block's Head of AI Capabilities Bradley Axen, a lot of the future of work. Speaking with Anthropic in an interview published October 8, 2026, he gave two reasons: they are easier to secure, and they help with other problems LLMs have, such as filling up disk space. He linked this to a surprise about how many things an employee can do on a laptop when not paying attention, things one assumes humans won't do because they know not to.